When building a timeline of Security posture attestation changes from the Activity Feed in Anthropic's Compliance API, expect automatic events to sometimes carry a later time than the change behind them. Their timestamp marks when the change was recorded. Changes made by a person are different, because their timestamp is the time of the change. The field that holds this time on an `org_security_control_attestation_updated` activity is `created_at`:

```json
"created_at": "2026-10-20T15:04:00.220114Z"
```